**Q: Brand new to Claude Data. What do I need to set up before I can ask for my first dashboard?**

Connect the data you want to ask about, because that step comes before creating anything in Claude Data. There are two kinds of connection. The first is a data warehouse, meaning your company's data platform, such as Amazon Redshift, BigQuery, ClickHouse, Databricks, or Snowflake. The second is any other app you've connected to Claude. With Salesforce connected, for instance, you can ask for a dashboard of your Salesforce opportunities. A warehouse therefore isn't the only route: a connected app can supply the data too. After the connection is in place, you ask your question and Claude writes the queries.